For requests needing more steps and planning, Block turned to Claude 3.7 Sonnet, while complex data analysis calling for sophisticated reasoning went to Claude 3.5 Sonnet. This task-based split was Block's practice when Anthropic published its case study on the company's use of Claude in Databricks. Tool use and code generation were the Claude capabilities that Block singled out as especially valuable.